Where should caching be set up when an agent's conversation runs for many turns on the Claude API? Split the prompt into the system prefix, which is static, and the tail of the conversation. Mark the prefix with a single explicit breakpoint. Cover the tail with top-level automatic caching, provided that automatic caching is available on the platform or setup in use.